Matching a tool's output to the right call in a Claude Managed Agents session depends on one ID. The session asks for a custom tool, one your application executes, through an `agent.custom_tool_use` event, and that event's `$event->id` is copied into the reply. In PHP the reply is an array whose `'type'` is `'user.custom_tool_result'`, and the ID goes under the key `'customToolUseID'`, written in camelCase:

```php
$result = [
    'type' => 'user.custom_tool_result',
    'customToolUseID' => $event->id,
    'content' => [['type' => 'text', 'text' => 'All 42 tests passed.']],
];
$client->beta->sessions->events->send($session->id, events: [$result]);
```

Before any of this, check `evaluated_permission`: confirm first on `ask`, and on `deny` skip both the execution and the reply.